**Q: We fixed a control that was marked Failed, and I want to attest to it as Completed. Will the earlier written answer survive?**

It might, but that is not guaranteed. On the Security posture page in claude.ai, Anthropic stores a control's latest attestation as fields (the control, value, dates, and the account of the person who attested) plus a comment, the written answer saved with it. When someone attests again, the fields are replaced, so Completed takes the place of Failed. The comment has three possible outcomes: it is kept, replaced, or deleted. These effects apply unless the save is refused, which the page usually does to protect an older comment that your data-handling settings have hidden.